A software tester bought Claude Pro through Claude Desktop on his Linux machine and has been hunting through app store subscription lists for a way to stop it. He is looking in the wrong place. A Pro, Max, or Ultra plan purchased on the web version of Claude (claude.ai) or in Claude Desktop (Mac, Windows, or Linux) is cancelled in Claude's own settings:

1. Log into the account in a web browser, or open the desktop app.
2. Click your initials or name in the lower left corner and select "Settings."
3. Go to Settings > Billing.
4. Click the "Cancel" button.

His plan stays usable until the current billing period ends. Doing this at least 24 hours before the next billing date avoids a charge for the following period.